**Q: Does Anthropic's plugin repo have anything on pulling live audio and transcripts out of a Zoom meeting?**

Yes. The GitHub repository anthropics/knowledge-work-plugins contains a partner-built Zoom plugin, a Claude plugin for planning, building and debugging Zoom integrations. Its rtms skill includes an example guide at `skills/rtms/examples/rtms-bot.md`, inside `partner-built/zoom-plugin/`. RTMS stands for Real-Time Media Streams. The guide covers building resilient RTMS bots that access a Zoom meeting's audio, video, transcription, screen share and chat without joining as a visible participant. It describes the connection flow, the skills and prerequisites involved, and a set of customizable retry and timeout settings.